**Making and listing an organization's service accounts from TypeScript**

The Claude API path /v1/organizations/service_accounts serves two requests for an organization's service accounts. A GET lists them and yields a `ServiceAccountsPageCursor`; with the Anthropic TypeScript SDK this is `client.organization.serviceAccounts.list`. A POST makes a new one and yields a `ServiceAccount`; the matching SDK call is `client.organization.serviceAccounts.create`. No ID is passed to these two calls, only an object of params.

```
// GET /v1/organizations/service_accounts
client.organization.serviceAccounts.list({ ...params })

// POST /v1/organizations/service_accounts
client.organization.serviceAccounts.create({ ...params })
```